**Are the cost numbers in the Claude Code Analytics API exact? I was going to label them "actual spend" in our report.**

Label them as estimates, because that is what the Claude Code Analytics API returns. For cost analysis, it reports token usage together with estimated costs, and both are broken down by Claude model. That lets you see which models your organization's Claude Code work ran on, how many tokens each one used and roughly what each one cost. The figures are aggregated by day, for the date given in the `starting_at` parameter of the `/v1/organizations/usage_report/claude_code` endpoint, which is part of the Admin API.